**Why one reply to every idle event doesn't work**

A client that sends a fresh `user.message` whenever a Claude Managed Agents (beta) session goes idle handles just one case out of three. New instructions fit an agent that completed its turn or was interrupted. An agent held up by tool calls needs those calls answered, and a session whose tracked list cost reached its budget needs the budget changed or removed. The `session.status_idle` event separates these cases in `stop_reason.type`, whose values are `end_turn`, `requires_action` and `budget_reached` respectively.